To work out where a local session listed by the Claude Compliance API belongs, read `organization_uuid` for its child organization and `workspace_id` for its workspace. The workspace value starts with `wrkspc_`, or is null when no workspace is attributed. The session itself is identified by a string starting with `clls_`, found in `id`. Uniqueness holds within the parent organization, and clients should not rely on the string's structure because the format can change without notice. Items from `GET /v1/compliance/apps/sessions/local` all have the `type` value `"compliance_local_session"`.